Years of client work have left a photography studio's Kiteworks storage in a tangle: nested directories with inconsistent labels, some in the wrong place, some empty. The studio manager wants help reorganizing the structure itself, beyond the individual documents.

The Kiteworks MCP Server, a Claude marketplace plugin that links AI assistants to Kiteworks over the Model Context Protocol (MCP), includes folder operations for this. An AI assistant can navigate folder hierarchies, and it can create, rename, move and delete folders. For the studio, navigation lets the assistant go through the nested levels, creation supplies a new folder for each year, renaming makes the labels consistent, moving puts misplaced folders under the right parent, and deletion removes the empty ones.